**My understanding is that `idle` is the green light for archiving or deleting any Claude Managed Agents session. Am I missing a case?**

Yes: open workflow runs. A Claude Managed Agents (beta) session can sit at `idle` while a workflow run is still open, and then the outcome of either call isn't fixed. An archive or a delete might return a 400 error, or it might go through. To avoid depending on that, end the runs beforehand. You can wait until each run has ended, or send a `user.message` that asks the agent to stop its runs. A `user.interrupt` is no substitute, since an interrupt doesn't end a run. Once the runs are over and the session is `idle`, archive or delete it.